Two questions and two answers about tents and stoves have gone by in a camping-gear rental chatbot, and Claude has condensed them. Now the customer asks about sleeping bags, and the developer must decide what the next request contains.

With on-demand compaction on the Claude API (beta, header `compact-2026-09-04`), the summary arrives as a signed `compaction` block that replaces what it covers. The four messages (user 1, assistant 1, user 2, assistant 2) are removed. The returned assistant message with the block opens `messages`, and user 3 follows:

```json
[
  {
    "role": "assistant",
    "content": [
      {"type": "compaction", "content": "Summary of the conversation: ...", "signature": "EuYBCkQY..."}
    ]
  },
  {"role": "user", "content": "Which sleeping bag suits a cold night?"}
]
```

The block is copied without changes, signature included, and this request sends the beta header as well.